**`/rewind` in Claude Code**

In a local terminal session, `/rewind` opens the rewind menu, and so does pressing `Esc` twice on an empty prompt. From the menu you roll the code, the conversation, or both back to an earlier prompt, which makes trying the bolder approach first a low-risk choice. The menu relies on checkpoints, and those cover only files Claude edited with its own file tools in your main conversation. A file touched only by a Bash command isn't restored. Checkpoints work alongside git and don't replace it.